A developer who signs up hoping to test Claude models at no cost will find zero free credits in the new account. That is the normal policy for the Claude API: there is neither a free usage tier nor a trial that a user can activate alone. Getting started instead means buying credits, with $5 USD as the smallest purchase, claiming the API credits included in a Max, Ultra, or Team subscription, or discussing an enterprise trial with sales.